Years ago someone at a greeting-card shop wrote a verse generator that wraps the customer's request between two marker constants and asks Claude to continue the text. Newer code in the same repository uses a different style. The team now wants `anthropic` Python SDK 1.x and needs to know whether the verse generator survives.

It does not survive unchanged. That style is the Text Completions API, which was removed from SDK 1.x. Four strings identify code that still depends on it:

```bash
rg -n -F -e 'completions.create' -e 'HUMAN_PROMPT' \
  -e 'AI_PROMPT' -e 'max_tokens_to_sample'
```

Each hit is classified before editing. Anthropic SDK call sites, tests and README snippets get edited, while an unrelated use of the same name is left alone. Running the search again at the end shows whether any Text Completions usage remains.